Outdated Claude mobile apps, meaning Claude for iOS before 1.260916 and Claude for Android before 1.261123, include the text of a chat search in the request URL. On Claude Enterprise, a customer-managed encryption key (CMEK) encrypts chat content, but URLs might be recorded in logs that the key doesn't cover. A phrase typed to find an earlier conversation could therefore be logged outside the organization's key. Updating the app to the listed version or a later one keeps chat search terms out of the URL.